**Parsing a successful effective settings response**

Code that reads an organization's enforced settings from Anthropic's Compliance API should expect four fields at the top of a 200 response to `GET /v1/compliance/organizations/{organization_id}/settings`. The Compliance API keys configured for the organization hierarchy are listed under `api_keys`. The organization's identifier is in `organization_id`. The settings currently in force are in the `settings` array. The fourth field, `type`, labels the whole JSON object with the string `"effective_organization_settings"`.